**Q: Which beta header turns on async tools (the `status: "running"` tool results) in the Claude Messages API? I've been hunting for the string.**

There is no string to find, because async tools need no beta header of their own. You use the feature through the request body. Declare the wait tool in `tools` with `{ "type": "wait_20261101", "name": "wait" }`, answer a slow call right away with a `tool_result` block whose `status` is `"running"`, and send a second `tool_result` for the same call when the work is done. Claude calls the wait tool when it has nothing else to do or say until a result arrives. Check that the feature is available on the platform you use.